**How can my script tell which plugin option Claude Code rejected?**

*I've been pattern-matching the `Failed to save configuration:` text from `claude plugin configure`, and it feels fragile. Is there something structured?*

Add `--json` alongside `--values-stdin`. When the command refuses a value, it also prints an object on stdout with a `refused` field. That field carries the `message` and, when one option is at fault, an `option` key identifying it. Treat `option` as something that may be missing, because it appears only in the single-option case.

```bash
claude plugin configure formatter@my-marketplace --values-stdin --json < values.json
```

In this example, `values.json` is a JSON object mapping option keys to single-line strings. A refusal saves nothing and exits `1`. The command requires Claude Code v2.1.285 or later.